**Q: I'm working through the "Using Haiku as a sub-agent" recipe in the Claude Cookbook. After Opus writes its answer, what's left to do? How does the chart actually get drawn?**

One step remains. In that Python recipe (published March 13, 2024), Claude Opus 5.5 (`claude-opus-5-5`) returns a text response that is meant to hold both a written answer and matplotlib plotting code. Step 7, the last step, pulls the matplotlib code out of that response, prints the non-code part so you can read the analysis, and executes the code to visualize the trend. If no code is found, it prints a message instead.

Execution uses Python's `exec`, which the recipe does only for demonstration. In production, run model-generated code in a sandboxed environment.